The issuer check comes first in the list of checks for a Claude Managed Agents workload authorization grant (an agent-identity JWT, beta, by request). `iss` must be an exact match for a customer issuer that you stored, which is the Anthropic URL identifying the customer's organization. Consider requiring the `tenant` claim to match that customer too. Claude Managed Agents gives each customer a unique issuer URL, but some other issuers serve many customers and use `tenant` to distinguish them.